Nadia is a freelance designer learning to code. She knows her agent project needs a secret key, but not where to put it or where to get one. The `/new-sdk-app` command, in the agent-sdk-dev plugin of Anthropic's claude-plugins-official repository, includes an environment setup step when it creates a Claude Agent SDK application.

First, it creates a file called `.env.example` with a placeholder in place of a real key:

```
ANTHROPIC_API_KEY=your_api_key_here
```

Second, it adds `.env` to `.gitignore`, so that Git ignores that file. Third, Claude explains how to get an API key from https://console.anthropic.com/. The command does not supply a key itself. Nadia obtains hers from that address, and the next steps that Claude provides after setup cover how to set it.